Requiring a tool call from Claude comes in two strengths on models that accept forced tool use, for example Claude Fable 5 or Claude Opus 5. If at least one tool must be used and it does not matter which, the Claude API request sets `tool_choice` as follows:

```json
{
  "tool_choice": {"type": "any"}
}
```

If one particular tool must be used, the value is `{"type": "tool", "name": "..."}` with that tool's name filled in. Several models, Claude Fable 5.1 and Claude Opus 5.5 among them, reject both forms.